**Q: We let a human reviewer approve each refusal retry, which can take ten or fifteen minutes. Can we stash the fallback credit token until then?**

No, that is too slow. A fallback credit token, returned with a refusal on the Claude Messages API under the `fallback-credit-2026-07-01` beta, has to be redeemed within 5 minutes of the refusal. Time is one of three conditions. The retry must also be the same request that was refused, and it must target a permitted fallback model rather than any model you like. Send the beta on the original request and on the retry. To keep the credit with a review step in place, the approval and the retry both have to land inside the 5-minute window.